A graduate student in a cell biology lab already uses Claude to think through her projects, and she wonders whether she can get human gene activity data to work with by typing a request instead of writing code. Synthesize Bio, a plugin listed in the Claude marketplace, is built for this. It lets Claude both generate and analyze gene expression data, and it describes the data as coming from a "virtual human." The input is a natural language prompt, meaning an ordinary written description, so she states what she wants in plain words. To start, she opens the Synthesize Bio page in the Claude marketplace and selects "Add to Claude." Synthesize Bio directs people to https://www.synthesize.bio/ to register for an account and to read more about virtual humans.